**Welcome note for a teammate taking over our Claude Managed Agents support agent**

Hi Priya,

Here is the short tour before you inherit the agent on Monday.

Begin with the agent configuration, since that is what every session runs. It holds five things: the model, the system prompt, the tools, the MCP servers and the skills. Configurations are versioned and reusable, so one of them can serve many sessions. If you prefer a visual interface, the Console agent builder in the Claude Console lets you create, configure and test agents.

Next, look at our permission policies. These settings apply to the agent's built-in tools, its MCP tools and its custom tools. For each call they decide among three treatments: the call is allowed, it waits for our approval, or the server checks it. We make calls to our custom refund tool wait for approval, so expect to be asked.

You have three ways of seeing what the agent is doing:

1. **While it writes.** Event deltas are live previews of the response text, placed on the session event stream while the model is still generating. Our chat window shows them.
2. **When something changes.** Webhooks send notifications to our HTTPS endpoint about events in our Managed Agents resources, for example a change in a session's status.
3. **When you want the record.** The session viewer in the Claude Console, along with per-session usage totals, shows what the agent did and what it used.

If a customer asks why the agent answered a certain way, the session viewer is where I would look first.

Tomás